`anthropic-java` and `anthropic-java-aws` are the two artifacts a Java project declares to use Claude Platform on AWS through the beta `AwsBackend` client. Both belong to the group ID `com.anthropic`, and both are required whether the build runs on Gradle or Maven. A Maven configuration at version 3.27.0 looks like this:

```xml
<dependency>
    <groupId>com.anthropic</groupId>
    <artifactId>anthropic-java</artifactId>
    <version>3.27.0</version>
</dependency>
<dependency>
    <groupId>com.anthropic</groupId>
    <artifactId>anthropic-java-aws</artifactId>
    <version>3.27.0</version>
</dependency>
```